**Worked example: a bug fix pull request to the Claude Cookbooks**

Suppose a contributor has fixed an error in an existing cookbook in the GitHub repository anthropics/claude-cookbooks and has refactored some of its code along the way. The pull request follows the template stored at `.github/pull_request_template.md`, whose five headings are Description, Type of Change, Cookbook Checklist (if applicable), Testing, and Additional Context.

Under Type of Change, the instruction is to check all the options that apply by turning `[ ]` into `[x]`. Two of the six options fit this work, so the contributor marks both:

```markdown
- [ ] New cookbook
- [x] Bug fix (fixes an issue in existing cookbook)
- [ ] Documentation update
- [x] Code quality improvement (refactoring, optimization)
- [ ] Dependency update
- [ ] Other (please describe):
```

Had none of the first five options matched, the contributor would have checked "Other" and described the change.

Testing asks for a description of how the changes were tested, along with two confirmations. After running the notebook locally and seeing every cell finish without an error, the contributor writes a short account of that test and checks both boxes:

```markdown
- [x] I have tested this cookbook/change locally
- [x] All cells execute without errors
```

Additional Context is the last heading. There the contributor can add screenshots or other information about the pull request, and link to related issues, documentation or discussions.